**Refactoring diary: replacing manual trace headers with Anthropic SDK tracing in Python**

The service posts user messages to a Claude Managed Agents session, and the Claude API's OpenTelemetry spans must nest under ours. The original code used a general HTTP client, so it copied the active span's context into the headers by hand. Session creation did the same.

```python
import os
import httpx2
from opentelemetry.trace.propagation.tracecontext import TraceContextTextMapPropagator

events = [
    {
        "type": "user.message",
        "content": [{"type": "text", "text": "Summarize the open issues"}],
    },
]

headers = {
    "x-api-key": os.environ["ANTHROPIC_API_KEY"],
    "anthropic-version": "2026-10-21",
    "anthropic-beta": "managed-agents-2026-04-01",
    "content-type": "application/json",
}
TraceContextTextMapPropagator().inject(headers)

httpx2.post(
    f"https://api.anthropic.com/v1/sessions/{os.environ['SESSION_ID']}/events",
    headers=headers,
    json={"events": events},
)
```

After setting up SDK tracing, the header dict and the `inject` call went away. The SDK writes the W3C `traceparent` header itself when it is called inside one of our spans. Here `session` is an existing session, `events` is the list above, and the method is under `client.beta`:

```python
import anthropic
from opentelemetry import trace

client = anthropic.Anthropic()
tracer = trace.get_tracer("my-service")

with tracer.start_as_current_span("summarize_issues"):
    client.beta.sessions.events.send(session.id, events=events)
```

Three things needed attention afterward.

The trace now has an SDK span in the middle. Our span contains it, and it contains the API span.

All three layers have to be sent to one observability platform for it to present a single trace.

The propagator became relevant. The old code named the W3C propagator directly, whereas the SDK uses the one configured for the application. Ours was B3, so we added the W3C trace context propagator next to it.